Tomás blocked Claude Code's shell commands from reading a large folder of outdated datasets, then noticed that his analysis script needs one lookup table stored inside it. He would rather not unblock the whole folder.

The key for this is `sandbox.filesystem.allowRead`, part of Claude Code's sandbox, which isolates Bash commands on macOS, Linux and WSL2. It re-opens reading inside a region that `sandbox.filesystem.denyRead` blocks, and also inside a region that is hidden by default. Tomás keeps the folder under `denyRead` and adds the table's path to `allowRead`, in any settings file: user, project, local or managed.

If the entry has no effect, his organization may have set `sandbox.filesystem.allowManagedReadPathsOnly`. That key goes only in managed settings, the settings an organization deploys, and it makes Claude Code honor `allowRead` entries only from managed settings. An administrator would then have to add the path there.